**We're on a Claude Team plan, and I heard Claude Whiteboards is already switched on by default for Team. Did I get that right?**

Yes. Claude Whiteboards, the feature where a team brainstorms with Claude on one shared board, is on by default on Team plans, according to Anthropic's changelog entry announcing its general availability. Enterprise plans were handled differently in the same announcement: there, the feature was set to turn on by default on January 6, and only for eligible organizations that had not chosen a setting. For Team plans, the entry simply stated that the default is on.